**`slab/` looks empty in my object listing. Am I clear to delete the storage destination?** *Claude Platform, EFS, Amazon S3.*

Check more than the current objects first. Before you delete a storage destination for Enterprise Frontier Safeguards (EFS, in beta) on Claude Platform, both `slab/` and `media/` should be empty in two places: at the top of the bucket and under `safeguards-data/`. Old versions and delete markers count as contents too, so a prefix with no current objects might not be empty yet. The bucket's lifecycle rules clear those versions and markers at least 3 days after each delete, so wait for them. The destination delete can't be undone, and Anthropic's access has to stay until it finishes.